**Can I treat a successful Message Batches create call as proof that the customer's user profile ID is good?**

Usually not. When you create a message batch on the Claude API, only the format of the user profile ID (the end customer's `uprof_` ID in `anthropic-user-profile-id`) is checked. The exception is a workspace that has a user profile attached, where creation isn't limited to the format check.

A well-formed ID that would fail the rest of the check, for example one from a different organization, still gets the batch created. Each request in that batch then fails with an `errored` result containing an `invalid_request_error`. All of them fail because the batch's header applies to every request in it, so inspect the results as well as the create response.